A crop-monitoring agent orders satellite imagery, and one pause for it lasted forty minutes. The developer had declared a ten-minute maximum and expected the platform to cut the pause off.

With async tools on the Claude API, the timer belongs to the application. The wait tool, which lets Claude wait for a slow result on a model that supports async tools, accepts a maximum:

```json
{ "type": "wait_20261101", "name": "wait", "max_wait_seconds": 600 }
```

The API passes that value to Claude and doesn't enforce it. Claude can also set an optional `timeout_seconds` in a wait call's input to limit that one wait, and the API doesn't act on it either.

The agent's loop should take whichever of the two values is smaller and answer the wait call when that time passes. If neither is set, no limit exists, so the developer should consider choosing one.